**Why the reviewer cannot quote its own key file**

Findings from a review agent quote what it reads, so an environment file holding an API key should never be readable to it. The Claude Cookbook's repository reviewer, `scheduled_review.py` (Python Claude Agent SDK), keeps `reviewer.env` in the service directory it runs from. It also declines to start when the repository under review lies inside that directory, since it would be unable to see the code. One default lies behind both the protected key and that refusal: the script denies itself `Read` access to its service directory.